# Decision guide: which Claude Code MCP control to use, and how to deliver it

Each administrative control over Model Context Protocol (MCP) servers has its own delivery rules. Start from the outcome you want.

**Everyone must use exactly the servers you list.** Deploy `managed-mcp.json`, a fixed set with exclusive control. This choice needs access to the machines: the file goes in `/Library/Application Support/ClaudeCode/`, `/etc/claude-code/`, or `C:\Program Files\ClaudeCode\` by way of MDM, GPO, fleet management, or some other process with administrator privileges. An organization that relies only on server-managed settings can't set it that way.

**You want the fixed set plus claude.ai connectors.** Add `allowAllClaudeAiMcps`, which loads the connectors Claude Code fetches itself beside `managed-mcp.json`. Outside managed settings sources it has no effect, and a `managed-mcp.json` on the host of a cloud session continues to suppress the connectors for that session.

**Everyone should receive some remote servers and keep their own.** Use `managedMcpServers`. It works only from a managed settings source: server-managed settings, a gateway policy, `managed-settings.json`, an MDM profile, or the HKLM registry. Users can't delete these servers, and `claude mcp remove` answers `MCP server "<name>" is provided by your organization (managed settings) and cannot be removed locally.`

**Users choose, and you filter.** Use the allowlist `allowedMcpServers`, the denylist `deniedMcpServers`, or both. Any settings scope can hold them, but to enforce them, deliver them through server-managed settings, `managed-settings.json`, an MDM profile, or the registry.

**The filter should apply differently in Claude Desktop.** Set `desktopMcpServersListScope`, from managed settings sources only. It decides where the two lists apply to servers users add to Claude Desktop. You can have `claude_desktop_config.json` servers checked in Chat and Cowork too, or have local Code tab sessions apply the denylist alone.